**Q: Skimming the file names in the Zoom Qt quickstart, I figured `QtVideoWidget` handles everything about video, color conversion included. Is that how it's split?**

No, the work is divided among several classes. In the `videosdk-linux-qt-quickstart` project from the Zoom plugin's SDK wrappers guide, `QtVideoWidget` is responsible for video display, and YUV→RGB rendering belongs to `QtVideoRenderer`. Two handler classes cover the two kinds of video: `QtPreviewVideoHandler` deals with self video, and `QtRemoteVideoHandler` deals with remote video. `QtMainWindow` is the main window. Each of these five classes has a `.h` and a `.cpp` file. The program's main entry is the file `zoom_v-sdk_linux_bot_qt.cpp`.